During an online auction, bidders type messages to the whole room or to the auctioneer alone. The developer has to display each incoming message with its author and show who it was addressed to.

The Zoom Video SDK for Web fires `chat-on-message` when a chat message is received. The payload has an `id`, the `message` text, a `timestamp` and a boolean `isPrivate`. The `sender` object holds `userId`, `name` and an optional `avatar`. The `receiver` takes two forms, an object with `userId` and `name` or the string `'everyone'`, so the handler should check which one arrived before reading a name.

```typescript
client.on('chat-on-message', (payload: {
  id: string;
  message: string;
  sender: { userId: number; name: string; avatar?: string };
  receiver: { userId: number; name: string } | 'everyone';
  timestamp: number;
  isPrivate: boolean;
}) => {});
```

This shape is documented in the partner-built Zoom plugin for Claude.